**Estimating the cost of a turn that changed models partway**

A cost estimate for a Claude Fable 5.2 turn that was declined mid-stream and then finished by another model has two components. Normal rates apply to the mid-stream decline, and the model that stepped in bills its work at its own rates. For declines that arrive before any output, Anthropic's "How refusals are billed" page gives the rule. These billing terms belong to refusal fallbacks, the Claude Messages API beta that a request turns on with `fallbacks`.